**How Claude Opus 5.5 is identified in the model list**

Each entry returned by the Claude API's `GET /v1/models` endpoint pairs a readable name with a unique identifier. In the sample List Models response that Anthropic publishes, the entry has type `model`, belongs to the `opus` line, sits in the `active` lifecycle stage, and displays as "Claude Opus 5.5". An excerpt of that object follows, and the identifier in its `id` field is `claude-opus-5-5`:

```json
{
  "id": "claude-opus-5-5",
  "display_name": "Claude Opus 5.5",
  "lifecycle": "active",
  "line": "opus",
  "type": "model"
}
```